Blank chat bubbles appear in a library catalog assistant, usually right after a book search has been handed back to Claude. No error shows up in the logs, and the call reports a normal finish.

This matches a known pattern on the Claude Messages API. Claude sometimes returns an empty response, exactly 2–3 tokens with no content, with `stop_reason: "end_turn"`. It typically happens when Claude determines that the assistant turn is complete, particularly after tool results.

There are two common causes to look for in the message history:

1. A text block placed immediately after a `tool_result`. The history then shows user text following every tool result, and Claude ends its turn to follow that pattern.
2. Claude's completed response sent back with nothing added. Claude already determined that it was done, so it remains done.

In Python, the symptom is easy to log:

```python
if response.stop_reason == "end_turn" and not response.content:
    print("Empty response")
```